A data engineer at a wealth manager dreads each model release, because last time the comparison stalled on outdated written procedures and figures that had to be gathered by hand. She wants the next round to go without friction. According to Anthropic's guide "The AI investment firm," leading firms do two things so that evals, the scored tests built from a team's real work, run smoothly on a newly released model. They keep their skills current, a skill being a set of instructions that Claude follows much like an employee would. They also connect Claude to their data providers and internal systems. These firms run the same evals on the new model and compare its work with the current model's, upgrading if the scores hold.